Writing certain keys into an MDM profile, into the local configuration file or into a bootstrap server's JSON response changes nothing in Claude Desktop on third-party (3P) deployments, because the app disregards them in each of those places. For these keys the Enterprise Admin Console is the one place that can supply a value, and they are marked with the label "Admin Console only".